**Zero cache creation values in the OpenTelemetry export**

An OpenTelemetry export from third-party (3P) Claude Desktop can show `0` in both `cache_creation_5m_tokens` and `cache_creation_1h_tokens` on the API request event. One cause is an LLM gateway that leaves part of the provider's `usage` data out of its responses. The missing part carries `ephemeral_1h_input_tokens` and `ephemeral_5m_input_tokens`, and its name is `cache_creation`. Configure the gateway to pass that object back to the client.